**My assumption is that the engineers who get the most out of AI are simply the best coders. Does Anthropic see it that way?**

Not quite. In presenting Claude Frontier Academy, its training program for hands-on Claude skills, Anthropic says the engineers who drive the most value share a way of working that reaches beyond writing code. They choose the problems worth solving, build on the company's own systems and data, get the work through security review, and change how the teams around them work. Then they teach others, and the skills spread through the company. Anthropic adds that one team like that can change how a business operates, and that the companies moving fastest with AI are those turning a few such people into many.